Claude Dashboards and Claude Motion are two products that Anthropic released in beta. Claude Dashboards is for building live dashboards, and Claude Motion is for animating explainers. The same announcement changed the status of Docs, Slides and Design, which came out of beta and became available on every Claude plan, including Free.